A Claude Managed Agents session cannot be the starting point of a PHP integration, because its `agent` argument has to point at something that was created earlier. In the call below, `$agent->id` must already belong to a real agent:

```php
$session = $client->beta->sessions->create(
    agent: $agent->id,
    environmentID: $environment->id,
);
```

When provisioning happens in code with the Anthropic PHP SDK, the value of `$agent` comes from a prior call to `$client->beta->agents->create()`.